**Q: Setup refused my Windy key. It has quotes in it. Why?**

The quotes are the cause. In Anthropic's road trip planner quickstart, the setup script `./agents/setup.sh` refuses any vendor key that contains quotes or spaces, because it interpolates the key into a YAML body. The rule covers both vendor keys that the quickstart uses, `WINDY_API_KEY` and `NATIONAL_PARK_SERVICE_API_KEY`, which you fill into `.env`. Check the value for quote characters and spaces, remove any that are not part of the key, and run `./agents/setup.sh` again.